**Oversized requests, bad keys and other statuses in Ruby**

A request to the Claude API that exceeds the size limit gets a 413, which Ruby code rescues as `Anthropic::Errors::ContentTooLargeError`. A credential problem gets a 401, rescued as `AuthenticationError` from the same module. The rest follow the pattern, each with the `Error` suffix:

- 400 raises `BadRequestError` and 403 raises `PermissionDeniedError`.
- 404 raises `NotFoundError` and 409 raises `ConflictError`.
- 422 raises `UnprocessableEntityError` and 429 raises `RateLimitError`.
- 504 raises `GatewayTimeoutError` and 529 raises `OverloadedError`.

```ruby
begin
  # Claude API call
rescue Anthropic::Errors::ContentTooLargeError
  # shrink the request
end
```